**Every pair of requests in my Claude API chat differs, obviously, since the conversation grows. So how does diffing them reveal a caching bug?**

Only the overlap has to match. The previous request's prompt should reappear byte for byte as a prefix of the next one, and the newly appended turn at the end is a legitimate difference. The procedure:

1. Log the full JSON body of several consecutive requests.
2. Strip all `cache_control` markers, because the moving marker always differs and isn't an invalidator.
3. Diff each adjacent pair.
4. Ignore the new turn at the tail.

The first difference that remains inside the overlapping region is the invalidation point. Prompt caching is a prefix match, so everything after that position stops hitting.